# Code review: a Basic auth credential for a Claude Tag Bundle

A teammate proposed this JSON body for the beta Create Bundle Credential endpoint of the Claude API. The goal is for Claude Tag to authenticate sessions to `/reports` paths on `example.com` and the hosts under it.

```json
{
  "allowed_hosts": ["*.example.com"],
  "path_prefixes": ["reports"],
  "auth": {"type": "basic", "username": "reporter", "password": ""}
}
```

**The required `display_name` is missing.** A request needs `allowed_hosts`, `auth` and `display_name`; only `path_prefixes` may be omitted. The name must fit on one line and stay within 255 characters.

**The wildcard leaves out the bare domain.** An entry written as `*.` plus a domain covers the hosts under that domain and excludes the domain itself. Add `example.com` as its own entry. The list has room for 1 to 100 entries.

**The prefix needs a leading slash.** Every entry in `path_prefixes` starts with `/`. The field allows up to 8 entries of up to 128 bytes each. Replacing the list with null or `[]` would send the credential to every path, which is broader than the stated goal.

**The empty password is acceptable.** For `basic`, the password can be empty or as long as 8,192 bytes, while the username needs 1 to 512 bytes. Neither value appears in any response.

The corrected body:

```json
{
  "allowed_hosts": ["example.com", "*.example.com"],
  "path_prefixes": ["/reports"],
  "display_name": "Reports login",
  "auth": {"type": "basic", "username": "reporter", "password": ""}
}
```